**We'd like to manage Claude Enterprise custom roles as code, syncing definitions from a repo. How far does the Admin API take us?**

Only as far as reading. Custom roles are read-only through the Admin API, so a sync job can't push definitions. A role is either defined in claude.ai organization settings or provisioned by Anthropic.

You can still pull the catalog: the roles and the permissions each one grants. That is enough to compare the live setup against your repo and flag differences for someone to fix in settings. The read endpoints accept the `read:members` scope and work with an organization-level key. What comes back is your own organization's catalog only. These endpoints exist for Claude Enterprise organizations and aren't available to Claude Console organizations.